**Which model version a skill or command gets on cloud providers**

The session's own version of a model family became the version that skills and commands use, under a change in Claude Code 2.1.354 (December 21, 2026). The change covered three providers: Microsoft Foundry, Amazon Bedrock and Google Cloud's Agent Platform. It applied to skills and commands that name only the family in their `model` field, written as `model: opus`, `model: sonnet` or `model: haiku`.